The engineering director of a ten-person consultancy wants a simple rule for Claude Code: among the tool connections staff set up, only the GitHub one should work, and nobody should be able to approve extras.

Two keys in `managed-settings.json` express that rule:

```json
{
  "allowManagedMcpServersOnly": true,
  "allowedMcpServers": [
    { "serverName": "github" }
  ]
}
```

The `allowedMcpServers` array is the allowlist of MCP servers, which connect Claude Code to external tools, and here it admits only the server named `github`. Setting `allowManagedMcpServersOnly` to `true` locks the allowlist to managed settings, so lists in user, project and local settings are ignored.

Staff can still add MCP servers of their own, but only servers that match the managed allowlist load. Some servers skip the allowlist, such as `managedMcpServers` entries, and users can still block servers through `deniedMcpServers` in their user settings.